`cargo add anthropic schemars serde --features anthropic/schemars,serde/derive` is the setup command for typed tools and structured outputs in the Anthropic Rust SDK (beta). It adds three crates: `anthropic`, `schemars` and `serde`. It also switches on two Cargo features, the SDK's `schemars` feature and serde's `derive` feature. Typed tools describe a tool's input as a Rust type, and structured outputs deserialize Claude's JSON reply into one.

```bash
cargo add anthropic schemars serde --features anthropic/schemars,serde/derive
```